Out of habit from web projects, Jonas runs his JavaScript through a minifier and commits only the compact output. He has done the same for a plugin he wants listed in the Claude plugin directory, so the repository holds one dense, unreadable file where his source would be.

That habit works against him here. After submission, the directory runs a security scan that looks for undisclosed behavior such as hidden code or data sent elsewhere, and code that the security scan can't read is held for a reviewer. To prepare, Jonas should commit readable source instead of compiled, packed, or minified code. Replacing the minified file with the original source makes the plugin's behavior visible to the scan. His README should also describe everything the plugin runs, sends, or fetches.